**Design note: checks in Claude Science and what you can change about them**

Claude Science (beta) includes several checks that can slow work down, and they differ in how much control they leave to you.

The first concerns Python packages. Because a release on PyPI might have been hijacked, some installs ignore releases that have been out for under seven days. The cost is that an older version may be installed in place of the newest, or that the install doesn't complete. The override is narrow: you ask Claude to install one exact version without waiting. It is meant for a release that you both need and trust, which leaves that judgment with you.

The second is approval prompts. By selecting **Auto** in the message box's permission setting, you let Claude keep going instead of asking about every step. Checking doesn't disappear in this mode, since automated safety checks still run ahead of most of Claude's actions. People whose message box shows separate **Chat** and **Cowork** options don't have the setting yet.

The third is message flagging. A flagged message can show up as Claude changing models or pausing partway through a conversation. Which kinds of requests can be flagged, and what follows, is explained in the Claude Help Center, with one article per model family:

- Opus models: support.claude.com/en/articles/16049681
- Sonnet models: support.claude.com/en/articles/17161993
- Fable models: support.claude.com/en/articles/15363606